A project coordinator is told that IT has already added Claude to everyone's Google apps, but he opens a spreadsheet and has no idea where to find it.

What IT installed is Claude for Google Workspace, the sidebar extension in beta for Pro, Max, Ultra, Team, and Enterprise plans. He starts it from inside a file:

1. Open a Google Docs, Sheets, or Slides file and go to Extensions > Claude > "Open Claude."
2. The first time, Google asks him to allow the permissions Claude needs. He reviews them and clicks "Allow."
3. In the sidebar, he signs in with his Claude account. Enabling his connectors at this point is optional.

He can then ask about the file, for example "What does column F calculate?" or, in a document, "Summarize this document in five bullets."